Catalog, product, order and account are the subjects named by five tools in one shopping plugin for Claude. Two refer to the catalog (`search_catalog` and `lookup_catalog`), one to a product (`get_product`), one to orders (`search_orders`) and one to the account (`get_account`). The plugin that provides them is Shop, found on the Claude marketplace at claude.com/marketplace/plugins/shop.